**I'd like to nudge the folks whose Claude usage isn't assigned to any department. How would I get that list from the API?**

Start from a Usage and Cost Analytics API cost request grouped by `tags.claude_apps[cost_code]` and make two changes. First, group by `actor` in place of the tag. Second, add a `claude_apps` filter with an empty value, which in a URL is written:

```
tags[claude_apps][cost_code][]=
```

Replace `cost_code` with your own tag key and leave `claude_apps` unchanged. The result shows who has usage with no tag value. Before you nudge anyone, remember that some cost has no value even when a member tags everything. Chat and session tag reports are in beta for eligible Claude Enterprise organizations.